Order Management for Etsy is a plugin listed in the Claude marketplace on claude.com. It lets an Etsy seller manage orders in a chat with Claude. The seller can see what to ship first, make a packing list, check personalization before making an item, add tracking numbers, and answer buyers who ask "where is my order". The plugin's listing states that the seller approves every tracking number before it is sent.